**What tools does the LILT plugin give Claude?**

LILT, a translation plugin listed in the Claude marketplace under the tagline "High-quality translation with human verification," provides five tools:

- `translate_text`
- `translate_files_with_verification`
- `get_credit_balance_information`
- `check_job_status`
- `download_job`

Going by their names, two concern translation itself (one for text, one for files with verification), two concern jobs (checking status and downloading), and one concerns credit balance information. LILT's listing says users submit content with a simple prompt for brand-aligned translation, by either customized AI or human-verified translation. The plugin can be added to Claude from its listing page.